**Q: I asked Claude for a "UGC video" through QuickDesign and it asked whether the person should talk. Why the question?**

Because the phrase has two meanings, and the `quickdesign` skill tells Claude not to pick one silently. A "UGC video" can be a spoken creator clip, driven by a script with voice and lip-sync. It can also be a motion-only beat, such as an OOTD (outfit of the day) reveal, b-roll, or animated stills with text overlays added in post. The skill treats both as legitimate creative formats. Claude goes ahead without asking on a strong signal, like a supplied script or the words "no audio". For an ambiguous request, it surfaces the speech-or-silent choice through the `AskUserQuestion` tool and recommends the option that better fits the brief.